New to the team behind a home-repair scheduling agent, a junior engineer is asked to confirm that saved test conversations display properly. He has never seen a good one and has nothing to compare against.

The full eval viewer of the claude-api skill, built by `build-report.mjs`, has a recognizable layout in its Transcripts tab when the trace format is right:

- The system prompt appears as a collapsible card.
- User turns and assistant turns appear as distinct bubbles.
- Any tool call and any tool result is rendered as its own card.

For the scheduling agent, a calendar lookup should therefore show up as a card for the call and a card for its result, never as raw JSON inside a text bubble. He should click into at least two examples. A different layout means that the runner's trace writer is emitting the wrong format.